**Structure of the `modelPicker` setting**

In Claude Code v2.1.242 or later, `modelPicker` is an object with an `options` array and an optional `replaceBuiltInOptions` Boolean. Each entry in `options` is one row of the `/model` picker. A row must have `model`, and it may have `label`, `description` and `behavesAs` (the last requires v2.1.257 or later). When `label` is missing, the title is the built-in name for a model Claude Code knows, or the model ID otherwise. When `description` is missing, Claude Code writes a generic second line.

```json
{
  "modelPicker": {
    "options": [
      { "model": "us.anthropic.claude-opus-4-8", "label": "Opus (production)" }
    ]
  }
}
```